A long, asynchronous Claude Fable 5 agent sometimes has to show the user exact content mid-task, such as a code snippet or a direct answer, and then keep working. Tool inputs are never summarized, so a client-side tool can carry that text intact while the turn continues. This is the send-to-user tool, defined as `send_to_user`. Claude Fable 5 rarely calls it without a system prompt instruction such as this one:

```text
Between tool calls, when you have content the user must read verbatim (a partial deliverable, a direct answer to their question), call the send_to_user tool with that content. Use send_to_user only for user-facing content, not for narration or reasoning.
```